A 3D-printing shop is building an agent that repairs customers' model files and then sends jobs to the printers. The owner is happy for file repairs to happen alone, but spent filament cannot be unspent.

Claude Managed Agents (beta, header `managed-agents-2026-04-01`) handles this with a `permission_policy` on each tool. It has three types:

- `always_allow`: the server allows the call.
- `always_ask`: the call is held until you approve it.
- `auto`: the server evaluates the call, then allows it, denies it or pauses it for approval.

`auto` is the recommendation for most tools, so it suits editing files in the sandbox. Choose `always_ask` instead in two cases: when you cannot undo the tool's changes outside the sandbox, and when relayed end-user text or text in a tool result should not be enough to make it run. Starting a print falls under the first case.